**When a pending Claude Desktop update is forced**

A downloaded update cannot sit unused indefinitely. Claude Desktop counts the hours since the download, skipping any time when the app is closed or the computer is asleep. At 72 counted hours with the update still pending, it looks for 10 minutes without user activity and restarts, giving one minute's warning through a notification. A task in progress or an unanswered update server postpones the restart. This behavior is the update enforcement in Claude Desktop, and it is always on, including in third-party (3P) deployments.